Hoping to avoid restructuring his cluster, Nico tried two shortcuts to stop Claude Code sessions from killing each other when memory ran out. His Kubernetes runner, part of a self-hosted environment (public beta on Team and Enterprise plans), runs several cloud sessions under one shared memory limit. First he flipped the kubelet's `singleProcessOOMKill` setting. Then he added `ulimit -v` to his wrapper script, the script from which he mints per-session credentials.

Neither works. No value of `singleProcessOOMKill` separates sessions that share a limit. A memory `ulimit` can't cap a session's total either, because the kernel applies a value such as `ulimit -v` to each process separately, and a session is the Claude Code process plus whatever it starts.

Real separation means running each runner at `--capacity 1`, one per container, with `limits.memory` set to one session's memory.